"Extra inputs are not permitted", when the Claude API reports it on a path that starts with `thinking` and thinking is off, has a one-step fix: cut the object down to its `type`. Remove `display`, `budget_tokens` and `block_binding`, and send one of these values for `thinking`:

```json
{"type": "disabled"}
```

```json
{"type": "between_tools"}
```

The first form suits Claude Opus 5 and Claude Haiku 5.5, and the second is accepted only by Claude Sonnet 5.5. All three models take their form at `high` effort or lower.